**Case study: Anthropic's data plugin for Cowork**

Anthropic's data plugin for Cowork shows how skills and Model Context Protocol (MCP) servers fit into one package. As described on April 22, 2026 in "Building agents that reach production systems with MCP," it consists of 10 skills and 8 MCP servers, for apps like Snowflake, Databricks, BigQuery, Hex and more.

**The servers.** MCP is the part that gives an agent access to tools and data from external systems. In this plugin, 8 servers do that job.

**The skills.** A skill teaches procedural knowledge: how to use the available tools to get real work done. Anthropic calls skills and MCP complementary, says that the most capable agents use both, and credits skills with making MCP servers scale beyond a handful of connections.

**The package.** Plugins for Claude let a developer put skills, MCP servers, hooks, LSP servers and specialized subagents into a single distribution that is easy to consume. Anthropic considers this approach the best way to unify several context providers with minimal friction.

**The result.** Anthropic says, without naming a particular model version, that pairing servers with skills lets Claude act more like a domain specialist. The tools arrive through MCP, and the skills let Claude orchestrate workflows end to end.

**A related client-side pattern.** Packaging is the plugin author's concern, while managing context falls to whoever builds the MCP client. For that builder, the same post describes programmatic tool calling. Tool results go to a code-execution sandbox instead of straight to the model, the agent loops, filters and aggregates across calls in code, and context receives only the final output.